Two messages reach `claude-sonnet-5-6` through the Claude API. The first asks why ice floats, which is a science fundamental, so the reply comes directly. Math, established facts, coding concepts, brainstorming, creative writing, greetings and analysis of text already in the conversation get the same treatment. The second asks for current mortgage rates, which change. For that one, as for news, announcements, prices, scores, statistics, details about organizations, people or products that may have changed, and explicit lookup requests, the model calls the web search tool when the request includes it.